**The Covered Model designation: seven models, one rule**

"Covered Model" is Anthropic's designation for a Claude model with a model-specific data retention requirement. Use of such a model requires 30-day data retention, except where the organization qualifies to use it with zero data retention. Seven models carry the designation:

| Family | Covered Models |
|---|---|
| Claude Fable | Claude Fable 5.2, Claude Fable 5.1, Claude Fable 5 |
| Claude Mythos | Claude Mythos 5.2, Claude Mythos 5.1, Claude Mythos 5 |
| Claude Opus | Claude Opus 5.6 |